**"Your organization's policy doesn't allow changing this setting."**

This text appears when an Owner hovers over an **Enable Claude Tag in Slack** switch that can't be turned on in Claude admin settings. It means a compliance configuration on the Claude organization is blocking Claude Tag, the product that brings `@Claude` to a paired Slack workspace. Claude's reply in Slack says that an admin for the organization can turn Claude Tag back on, but in this case not even an Owner can.